Bringing a particular page element into view is its own action in the browser toolset of Anthropic's beta Messages API. The element is named by reference through a `target` of type `BetaBrowserRefTarget`, and a `tab_id` can be supplied to pick the tab to act on. The action with this input, typed as `BetaBrowserScrollToInput`, is the tool named `scroll_to`.

```json
{"target": {"type": "ref", "ref": "ref_7"}, "tab_id": null}
```